**Checking cloud work against a release branch**

Ingrid asked Claude Code on the web to fix a checkout bug in a cloud session based on her main branch. The fix also has to ship on a release branch, and she wants to see how the session's work differs from that one. Her habit was to pull everything to her laptop and run the comparison there.

She can stay in the browser. In Claude Code 2.1.274 (September 17, 2026), Claude Code on the web added a branch picker labeled "Compare against" to a cloud session's diff view, the view that shows what the session changed. Before that release, the diff could be taken only against the base branch.

Ingrid opens the session's diff view, uses "Compare against" to select the release branch, and reads the changes relative to it. The picker works with any branch.